**Q: I went to open the Claude Science desktop app and it seems to be gone. Did Anthropic discontinue Claude Science? I had projects in there.**

Claude Science still exists, but it has moved. The standalone Claude Science desktop app has closed, and Claude Science is now part of Claude, where it is available to turn on. Only the separate desktop app went away.

Because you used the standalone app before, you can bring your earlier work over. Go to claude.ai/move-claude-science to add your work to Claude. Anthropic also publishes a migration FAQ for former users of the standalone Claude Science app, which is the place to look for questions about the move itself.